**Where a Sentry token must not go**

Three places are off limits for a Sentry token when setting up scheduled triage with Claude Managed Agents: the `.env` file, the shell environment and the agent prompt. Reading or copying the credential files that Claude Code keeps is also ruled out. Each credential has an owner, with the Sentry plugin's credential held by Claude Code and the scheduled agent's credential held by the vault. These instructions come from skill.md in Anthropic's Sentry triage quickstart, part of the claude-quickstarts repository.